**Q: Which env var got changed? The compliance event for the environment only gives me numbers.**

A: The event can't tell you which one. For environment variables, an `environment_updated` activity in the Claude Compliance API (`GET /v1/compliance/activities`) records key counts only, never variable names or values. Its `environment_variables` entry in `updates` has five counts:

```json
{
  "type": "environment_variables",
  "previous_num_keys": 4,
  "current_num_keys": 5,
  "num_added_keys": 1,
  "num_removed_keys": 0,
  "num_changed_keys": 1
}
```

`previous_num_keys` and `current_num_keys` are the totals before and after, while `num_added_keys` and `num_removed_keys` count variables added and removed. `num_changed_keys` counts variables whose value changed. The example shows one new variable and one existing variable with a new value.